"Send a placeholder now and the real answer later" was Priya's plan for a wind-load simulation tool in her architecture app. She had seen that pattern on the Messages API and meant to reuse it in a Claude Managed Agents session: reply "still computing", then follow up with the numbers.

Both products have a feature called async tools, but the two are different features. On the Messages API, your code tells the model that a call is still running and sends its result later. In Managed Agents, the server tells the model that the call is still running, and each call gets at most one result.

Priya's client should therefore skip the placeholder. She creates the session with `async_tools={"type": "enabled"}` on a model that supports the setting, starts the simulation in the background, and sends a single result when the simulation finishes.